A custom skill in Claude Cowork saves the way you handled a task so it runs with your standards from then on. First tell Claude your own rules, such as your entry format and sign-off rules for a decision log. Then send a prompt like this:

```
Make what we've done in this task so far into a skill called /decision-log.
```

Review the skill afterward, and save it if Claude hasn't already done so.